**Do newer Claude web search versions stay ZDR and HIPAA eligible?**

*Web search was eligible last time I checked. Nothing changes if I move to `web_search_20260209`, does it?*

Something does change. The web search tool (`web_search`) in the Claude Messages API is eligible for zero data retention (ZDR) and HIPAA readiness. However, `web_search_20260209` and later versions are not eligible by default for Legacy ZDR, Enterprise Frontier Safeguards ZDR, or HIPAA readiness. They use dynamic filtering, which relies on code execution and is eligible for none of those arrangements.

To turn dynamic filtering off, add this field to the web search tool's definition:

```json
"allowed_callers": ["direct"]
```